A bicycle parts retailer runs separate services for products, baskets, shipping, and returns rules. The developer adding an in-app assistant worries about two things: wiring it to each service one by one, and the assistant buying something by itself.

The shopping agent in Claude for commerce, an open-source reference blueprint for commerce agents on Claude, addresses both. It lives inside your app and reaches your systems through a single backend interface. You implement that interface over six kinds of service: catalog, cart, preferences, order, policy, and fulfillment.

No method on that interface places an order or moves money. The agent can fill a cart with brake pads and cables and then hand off to the retailer's checkout, where the customer confirms a staged summary in the app. The developer's integration job is to fork https://github.com/anthropics/commerce-agents and implement the shopping backend interface over the existing services.